The chief technology officer of a logistics firm wants one page she can put on screen to show which old system should be modernized first. Portfolio mode of `modernize-assess`, a command in the code-modernization plugin for Claude Code, writes that page to `analysis/portfolio.html`.

The page has one row per system. Its columns are System, Lang, KSLOC (thousands of source lines), Files, Complexity per KSLOC, Most complex file, Dep Freshness, Doc Coverage %, Complexity index and Risk. The index and Risk cells are graded from green to red, which gives the table its heat-map look. A recommendation of 2–3 sentences says which system goes first and why. The run starts with:

```
/code-modernization:modernize-assess --portfolio <parent-dir>
```

When the file is written, Claude tells the user to open it and then stops.